**Full tool list for the MAIA connector?**

The MAIA connector for Claude offers 20 tools for working with MAIA, the geospatial research engine that answers questions about places in the United States as map and table projects. In the alphabetical order of its Claude marketplace listing, they are:

```
add_county_of_choice
approve_step
create_project
find_county
get_import
get_project
get_run
get_upload_link
import_rows
list_projects
list_skills
maia_guide
project_schema
query_project
respond
save_skill
save_to_maia_memory
search_docs
send_message
stop_run
```

Through the connector, a user can start a project for a county, send follow-up requests, approve larger steps during a run, check progress, and save notes and skills for later projects.